**Writing an egress allowlist for Claude Managed Agents environment calls**

A platform team sends its Claude API traffic through an internal proxy that permits only listed pairs of method and path. The team needs rules for environments in Claude Managed Agents (beta, header `anthropic-beta: managed-agents-2026-04-01`). An environment is an object that sessions reference, and this team's environments are self-hosted.

```
POST   /v1/environments                                       # CreateEnvironment
GET    /v1/environments                                       # ListEnvironments
GET    /v1/environments/{environment_id}                      # GetEnvironment
POST   /v1/environments/{environment_id}                      # UpdateEnvironment
DELETE /v1/environments/{environment_id}                      # DeleteEnvironment
POST   /v1/environments/{environment_id}/archive              # ArchiveEnvironment
GET    /v1/environments/{environment_id}/work/stats           # WorkQueueStats
POST   /v1/environments/{environment_id}/work/{work_id}/stop  # StopWork
```

The first two rules share the collection path, where the method separates creating from listing. The next three share the item path. An update is a `POST` to that item path, and session resources follow the same convention: UpdateResource is `POST /v1/sessions/{session_id}/resources/{resource_id}`.

Two rules retire an environment, and they have different effects. The `DELETE` call removes the environment and answers with status 204, which the proxy's monitoring should count as success. The archive call leaves the environment in a terminal read-only state that new sessions cannot reference. The team can restrict both rules to administrators.

The last two rules exist for self-hosted work. WorkQueueStats reports the work queue's depth, its pending work and its workers. StopWork halts a work item that has been claimed. Both authenticate with `x-api-key`, so the proxy must forward that header, along with `anthropic-version` and `anthropic-beta`.